**Paying full price after a Claude refusal, or switching retries off**

If a retry after a refusal was billed normally with no credit, the model that answered may lie outside the permitted fallback models. The SDK lets you name such a model anyway, along with any number of others, and works through them from first to last. To stop refusal retries altogether, supply no entries. All of this is controlled by the fallback list of the Claude SDKs' beta client-side refusal fallback middleware, whose entries are shaped like `fallbacks` entries and have no default.